A developer reviewing CI costs sees that plugin listings are already verified when their pinned versions get updated. He proposes dropping the second, broader ownership check as a duplicate.

The two cover different ground in anthropics/claude-plugins-community. The `bump-plugin-shas` action, which discovers stale external SHAs and opens a PR to update them, contains the per-bump companion check: it verifies each entry it is about to bump. The `owner-liveness-sweep` action covers the whole corpus of external github.com entries, including everything that is not being bumped. If an owner or repository changes for an entry that isn't due for a bump, a per-bump gate never sees that drift. The sweep does, which is the reason to keep both in place.